**Post-incident review (illustrative): one project stops reaching Claude**

*Product: Claude Models on Google Cloud (Anthropic managed), the Claude API run by Anthropic and reached through a Google Cloud project.*

**What happened.** An engineer moved a chatbot to a new service account and, in the same change, removed role grants from every identity nobody recognized. The change contained two mistakes.

**Mistake 1: the service agent.** One unrecognized identity was the service agent, which is created for a project when `claude.googleapis.com` is enabled. Its role grants were deleted. Taking those grants away stops Claude Models on Google Cloud (Anthropic managed) from working in the project, so they must be left in place.

**Mistake 2: a read-only role.** The new service account had been given `roles/claude.viewer` (Claude Viewer). That role carries the `get` and `list` permissions on workspace resources and nothing more. The chatbot sends messages and counts tokens, and among the predefined roles the lowest that permits either is `roles/claude.user` (Claude User). These roles are granted on the Google Cloud project, so the corrected binding is:

```bash
gcloud projects add-iam-policy-binding my-project-id \
  --member="serviceAccount:my-app@my-project-id.iam.gserviceaccount.com" \
  --role="roles/claude.user"
```

**A proposal we declined.** Someone suggested `roles/claude.admin` (Claude Admin) for the chatbot to rule out further permission errors. Beyond what Claude User allows, that role adds the permissions checked on the Anthropic organization. Organization-level routes affect the organization as a whole and not a single workspace, and the chatbot calls none of them.

**Follow-up actions**

1. Exclude the service agent's role grants from IAM cleanups.
2. Bind message-sending workloads to `roles/claude.user` on the project.
3. Reserve `roles/claude.viewer` for identities that only read.